Creating a Zendesk ticket, retrieving it by ID and updating it correspond by name to three tools: `C_tickets_createTicket`, `C_tickets_getTicketById` and `C_tickets_updateTicket`. Looking up a user by ID matches `C_users_getUserById`, and listing active incidents matches `C_incidents_list_active_incidents`. All five belong to the tool list of Zendesk MCP Bridge, the Claude marketplace plugin that brings live Zendesk Support workflows into Claude.